Hannah, a technical writer, uses Claude Code for small Markdown fixes and has been adding "don't deliberate, just edit" to her prompts. She wants that as a standing choice.

The setting is `alwaysThinkingEnabled`. Extended thinking is on by default for models that support it, and setting the key to `false` turns it off for every session:

```json
{
  "alwaysThinkingEnabled": false
}
```

It can go in a user, project, local or managed settings file, though most people change it through `/config` instead of editing JSON. Writing `true` changes nothing, since thinking is already on.

Hannah's model matters. Opus 5.5, Sonnet 5.5, Haiku 5.5 and the Fable models always think, so `false` has no effect on them. On third-party providers, adaptive-reasoning models may still think too.